The Vibe Prospecting listing in the Claude marketplace names four uses for the plugin: finding qualified leads, researching prospects, creating personalized outreach and identifying talent. It states that all four are carried out directly within the chat. Vibe Prospecting supports them with B2B (business-to-business) data about companies and professionals.